Someone who handed Claude a long task in Slack may want a status update before the result arrives. Posting "how's it going?" under the original request does the job, as long as it goes in the thread where the task is running. The question gets through because a running Claude Tag session keeps reading new thread replies while it works.